**Q: Names or job titles when describing a process to `/process-doc`? People move around.**

Give the names. One of the three tips in the `/process-doc` skill of Anthropic's Operations plugin is "Name the people", and it addresses that very concern: "Even if roles change, knowing who does what today helps get the process right." The skill's template for a standard operating procedure (SOP) asks who is involved in several places. The header lists an Owner as a person or team, the RACI matrix shows who is Responsible, Accountable, Consulted and Informed for each step, and every detailed step has a Who field for the role.